# Design note: what a Security posture integration can take from the Compliance API

**Context.** The team wants its security tools to consume data from the Security posture page in claude.ai Organization settings, the page headed Security Center. That page measures the organization's Claude settings against Anthropic's recommended security controls. It reports only, so nothing about it modifies a setting.

**Decision 1: plan for two kinds of data.** The Compliance API exposes the changes that the page records, which arrive as Activity Feed activities, and it exposes current results, which come from an endpoint. If the organization already ingests the entire Activity Feed into its security information and event management (SIEM) system, the Security posture changes are already part of that stream.

**Decision 2: keep attesting out of the integration.** An attestation is a person's recorded statement of how the organization stands on a control. Someone who can attest creates it on the Security posture page. The Compliance API can read attestations but has no way to make one, so the design includes no automated attestation step.

**Decision 3: leave comments out of the data model.** When someone attests, the page can pose a question and sometimes insists on an answer. The answer is kept with the attestation as its comment, with a limit of 2,000 characters. Neither API path delivers it. An Activity Feed activity omits the comment and gives no sign that one exists, and the current-results endpoint returns no comments. A column such as "has comment" could not be filled from either path, so the schema drops it.